A data engineer has spent the afternoon in one Claude Code session. She set a check to repeat, left a job scheduled for later and forked the conversation to try another approach. Now she wants one place that shows what is still pending, and a way to stop the repeating check.

Claude Code 2.1.329 put these in `/tasks`. That release added the session's scheduled tasks, its `/loop` wakeups, the goal and the conversation's forks to the list. She runs `/tasks`, picks the wakeup and presses x. Claude Code asks first and then stops it.

The same release changed the counting. The `/tasks` header and the background count in the footer became one number, which covers shells, monitors, MCP calls, agents, workflows and scheduled tasks.